A runner, the program that executes sessions in a Claude Code self-hosted environment, can run several sessions at once, up to its configured capacity. It serves only one owner at a time. The runner locks to that owner when it claims its first session, so checked-out code never mixes between owners. Self-hosted environments are in public beta for Team and Enterprise organizations.